Rows can drop out of a Claude usage or cost report when it is limited by product: those with no product at all, and those credited to a product that was not requested. A second, unfiltered read gives a total to check against, and the gap between the two is the dropped amount. This behavior belongs to the `products[]` filter of the Usage and Cost Analytics API, which takes `messages_api`, `message_batches_api` and `managed_agents_api`.